Priya runs a small company that sells inventory software to bakeries. Her customers keep telling her that they copy stock counts out of her app and paste them into Claude to ask what to reorder, and the numbers are stale by the time they ask. She wants Claude to reach the live data in her product directly.

An MCP server is what she needs to build. MCP stands for Model Context Protocol, and an MCP server gives Claude access to a developer's product or data. Priya's team would build and host the server. Her customers would see it under a different name: to people who use Claude, an MCP server appears as a connector. "MCP server" is therefore the term for what her engineers build, and "connector" is the word for what a bakery owner adds and uses in Claude.